**Timeline of selected Claude Code changes, 2.1.84 through 2.1.86**

**2.1.84**

- The PowerShell tool for Windows appeared as an opt-in preview. Detection of dangerous removals of Windows drive roots, such as `C:\` and `C:\Windows`, was improved in the same release.
- Deep links, which are URLs beginning with `claude-cli://` that open Claude Code, started launching in the user's preferred terminal. Before this, they used whichever terminal came first in the detection list.
- Hooks, the handlers that run on named events, gained `TaskCreated`, which fires when `TaskCreate` makes a task. `WorktreeCreate` became usable with `type: "http"`, and its response JSON carries the new worktree's path in `hookSpecificOutput.worktreePath`.
- The `paths:` frontmatter field in rules and skills began accepting a YAML list of globs, which are wildcard file patterns.

**2.1.85**

- Windows work continued with improved detection of dangerous PowerShell commands.
- Deep link queries of the form `claude-cli://open?q=…` were extended to as many as 5,000 characters. A long pre-filled prompt comes with a "scroll to review" warning.

**2.1.86**

- The lists of excluded version control (VCS) directories gained `.jj` and `.sl`. As a result, Grep and file autocomplete stay out of Jujutsu and Sapling metadata.

Two threads run across these versions. PowerShell support was introduced in 2.1.84 and had its dangerous command checks improved one release later, and deep links first got terminal selection and then a longer query allowance.